**Pre-render checklist for a hand-built hillclimb `state.json`**

Run through these checks before passing an adapter's output (hillclimb state schema v2) to the renderer that builds `report.html`.

**Row grouping**
- [ ] In each `Example` (one eval case), the tag you want rows clustered by sits at `tags[0]`. Order matters: the first entry is the primary grouping key and the rest act only as secondary filters.
- [ ] Any grouping value that v1 kept in the singular `category` field has moved into `tags`, which replaced it.

**Failed runs**
- [ ] A `RepResult` (one repeated run of a case) that finished normally has no `status` field. The field appears only for outcomes other than `'ok'`.
- [ ] A rep that does have a status, such as `'truncated'`, has `"scores": {}`.

**Paired statistics**

A variant's `paired` object holds a `PairedDelta` per split and metric, comparing it with the baseline:

```json
"paired": {
  "test": {
    "correct": { "mean": 0.08, "ci_lo": 0.02, "ci_hi": 0.14, "n": 50, "significant": true }
  }
}
```

- [ ] `mean` is the average of per-case `variant_mean - ref_mean`, with the variant first in the subtraction.
- [ ] `ci_lo` and `ci_hi` form a Wald confidence interval over the per-case deltas.
- [ ] `n` counts only cases found in both variants, not the whole eval set.
- [ ] `significant` agrees with the bounds. It is true above because 0.02 to 0.14 excludes zero; bounds of −0.01 and 0.17 would make it false. The renderer uses this flag to gate cell heat-tinting, leaving within-noise cells neutral.